An IT administrator is preparing a laptop for a new analyst who will set up client crypto accounts from start to finish. He is tempted to copy over only the one file that runs the overall flow and wants to know whether that is enough.

It is not. The `tres-onboarding` skill of the TRES Finance plugin for Claude Code states its dependencies in its front matter:

```
compatibility: "Requires TRES Finance MCP connector and all sub-skills listed below"
```

Two things must be present. The first is the TRES Finance MCP connector. The second is every sub-skill, meaning each dedicated single-task skill that the onboarding flow invokes, such as `tres-wallets-upload` and `tres-data-collection-commit`. The onboarding skill carries no low-level logic and hands each of its 8 steps to one of these skills, so the administrator needs the connector and the full set of sub-skills on the laptop.